**Data catalog information (dbt) in Text to SQL prompts**

Data catalog information is context that the Claude Cookbook guide "Text to SQL with Claude" (September 23, 2024) suggests adding to prompts when a team manages its data with tools like dbt. Supplied alongside the schema, it can help Claude generate better queries. The relevant details include:

- table overviews from dbt `.yml` files
- column explanations, including calculations or business rules
- table relationships and data lineage
- data quality checks and expectations
- update frequency, for time-sensitive queries